Following a merger, a logistics software team runs services on AWS, Google Cloud and Microsoft's cloud. One shared component extracts shipment details into JSON, and the lead wants to avoid writing a fallback text parser for each environment.

Structured outputs, where a JSON schema defines the shape of Claude's response, have stable status on all of these platforms:

- Claude API
- Claude Platform on AWS
- Amazon Bedrock
- Amazon Bedrock (bedrock-runtime)
- Claude Models on Google Cloud (Anthropic managed)
- Claude Models on Google Cloud (Google managed)
- Microsoft Foundry

The team can build the component on this feature in each cloud without depending on a beta. The model still deserves a check: it must be one that supports structured outputs, such as claude-sonnet-5-6, and some schema rules and limits differ on Claude 5.5 and earlier models.